"Is all of our stored Claude data now under our own key?" The answer is not automatically yes. Some data can remain under Anthropic's key even when an organization supplies a key from its own cloud, and where the line falls is decided by the product in use. An administrator should check coverage for that specific product, for example Claude Enterprise or Claude Platform. This split is part of customer-managed encryption keys (CMEK), which encrypt certain data at rest and not necessarily all of it.